All the output allowance spent on reasoning and nothing left for the reply: Claude Sonnet 5.6 can end a Claude API request this way, particularly at `max` effort. Reducing effort is one remedy. Enlarging the allowance is the other, with 128,000 tokens as the upper bound, and a response with that much room should be streamed. The allowance, which covers thinking as well, is `max_tokens`.